A vault in Claude Managed Agents stores credentials for MCP (Model Context Protocol) servers and reaches a session through `vault_ids` when the session is created:

```json
{
  "agent": "agent_abc123",
  "environment_id": "env_abc123",
  "vault_ids": ["vlt_abc123"]
}
```

Every MCP credential in the vault is tied to one server URL. Anthropic uses that URL to match the credential to a server that the agent declares. The field is create-only, so it has to be in the create request.